**Q: Why bother classifying someone before day one? What is the reasoning behind the claude-for-legal worker-classification skill working that early?**

The skill, found in the employment-legal plugin of Anthropic's claude-for-legal repository, gives its rationale in one line: "The most expensive classification decision is the one nobody made consciously." The pattern it describes starts when someone says what they want, for example "a contractor". The engagement begins, and two years later the facts look like employment. To prevent that outcome, the skill walks the applicable classification tests on the proposed arrangement before it starts. It then tells the user when the arrangement being described does not match the structure they are trying to use.